**My shell points `ANTHROPIC_BASE_URL` at our gateway. Does that matter when I run Terraform with an org admin login?**

It does. When `ANTHROPIC_BASE_URL` names a proxy or gateway, the Anthropic Terraform provider (`anthropics/anthropic`, in beta) can send the organization admin token to that address. That token is the organization-level credential used for Claude API organization resources, such as the one from an `ant auth login` with the `org:admin` scope.

To prevent it, remove the variable for every Terraform command by prefixing the command with `env -u ANTHROPIC_BASE_URL`:

```bash
env -u ANTHROPIC_BASE_URL terraform plan
env -u ANTHROPIC_BASE_URL terraform apply
```

The prefix applies to one command only, so repeat it each time, including for `terraform destroy`.